`between_tools`, the Claude Sonnet 5.5 thinking type without up-front thinking, has two effort restrictions enforced with a 400 error. It is rejected when effort is `xhigh` or `max`. It is also rejected alongside a per-message `output_config.effort` (the beta way to change effort mid-conversation) whose value differs from the level already in effect. A conversation that needs different effort on different turns has to use adaptive thinking.